The troubleshooting table in the totalVI reference of the scvi-tools skill, in Anthropic's Bio-Research plugin, lists issues met when analyzing CITE-seq data (RNA plus surface proteins). For "Protein signal noisy" it gives the cause as "Background not removed" and the solution as using `get_normalized_expression` with denoising. For "Batch effects persist" the cause is "Need batch_key", and the solution is to ensure that `batch_key`, the argument naming the batch column, is specified.